During code review of an escape-room puzzle checker, a reviewer flags one line as a type mismatch. The request property is declared as `ThinkingConfigParam?`, yet the author assigned it an object of a different class. The reviewer asks for a wrapper or a cast.

Neither is needed. In the Anthropic C# SDK, `ThinkingConfigParam?` converts implicitly from the concrete variant classes, such as `ThinkingConfigAdaptive`. A variant is assigned straight to `MessageCreateParams.Thinking`:

```csharp
using Anthropic.Models.Messages;

var parameters = new MessageCreateParams
{
    Model = "claude-opus-5-6",
    MaxTokens = 16000,
    Thinking = new ThinkingConfigAdaptive { Display = Display.Summarized },
    Messages = [new UserMessageParam { Content = "Is this riddle solvable from the clues given?" }],
};
```

The conversion concerns C# types only, and each model still has its own rules about which variant it accepts. Claude Opus 5.6, for example, returns a 400 for `ThinkingConfigDisabled` and for a thinking budget.